**How Claude creates a listener with the listener-creator skill**

In the email-agent demo from Anthropic's claude-agent-sdk-demos repository, a listener is a TypeScript file that runs custom logic when an email event occurs. When a user asks for one, the listener-creator skill has Claude follow these steps.

1. If the intent is unclear, ask about the sender and keywords, the action that should happen, and how urgent it is.
2. Pick the event type, which is usually `email_received`.
3. Create the file in `agent/custom_scripts/listeners/` with the Write tool. It needs proper imports, a descriptive config, a handler that filters early, and suitable context method calls.
4. Return a reference to the listener in markdown.
5. Confirm with the user that the listener matches what they meant.

For step 3, a listener that handles emails, including one for the labeled event, begins with this import:

```typescript
import type { ListenerConfig, Email, ListenerContext } from "../types";
```

A scheduled listener leaves out `Email` and imports only `ListenerConfig` and `ListenerContext`.

While writing the handler, Claude applies the skill's best practices. The handler returns as soon as an email fails a basic test such as the sender. The listener ID is descriptive and unique. Calls to context methods go inside try-catch when appropriate, and notifications are reserved for things that are truly important.

In step 4 the reference takes the form `[listener:filename.ts]`, which lets the UI parse and link it easily. A file named `boss-urgent-watcher.ts` is therefore presented as `[listener:boss-urgent-watcher.ts]`, followed by bullets describing what the listener will do.